To get a refused personal-connector task moving again in a Slack channel, you don't have to change the model of the conversation. When Claude Tag (the `@Claude` app in Slack) has declined because a model it needs for connectors on your own claude.ai account is turned off, the repair happens at the organization level: your Claude admin re-enables Claude Opus 5. Once that is done, repeat the request in the thread, which carries on with whichever model it had before.